The React Native Video Sessions use case in the partner-built Zoom plugin for Claude gives a typical flow of five steps for a React Native app that uses the Zoom Video SDK:

1. The backend signs a short-lived Video SDK JWT (JSON Web Token).
2. The app initializes the SDK provider and listeners.
3. The app joins the session with a tokenized config.
4. The app drives helper APIs and event-based UI state.
5. The app leaves the session and cleans up resources.

Only the first step belongs to the backend, and the remaining four are carried out by the app.